Devon uses Claude Pro in a browser at his bike repair shop and wants it on his iPhone too. His business partner carries an Android phone. Both search their app stores for "Claude" and aren't sure which listing they should be looking for.

The name to look for is the same in both stores. Claude for iOS is listed on the App Store as "Claude by Anthropic," and Claude for Android is listed on Google Play as "Claude by Anthropic." Devon searches the App Store for that title, and his partner searches Google Play for it.

Both apps let users of consumer plans like Claude Free and Claude Pro rename or delete conversations, with different controls. On iOS, touching and holding a conversation in the chat list offers "Rename" and "Delete." On Android, the "⋮" menu of the open conversation offers them.